**Is there a sequence I should follow once a response with tool calls arrives, or can the steps go in any order?**

Anthropic's Python tutorial for an async tool loop on the Claude Messages API uses a fixed order:

1. Compute the hold limit, the longest time that a `wait` call may stay unanswered.
2. Collect late results (final results of finished background calls) with its helper, `take_finished(limit)`.
3. Answer the calls that aren't `wait`.
4. Answer the `wait` calls, after every new call has started.
5. Store the response.
6. Store the first results, followed by the late results.

```python
add_response(response.content)
add_results([*first_results, *late_results])
```

Step 5 comes late on purpose. The response enters `messages` only when each of its calls has a result, so an error during a hold can't leave a call unanswered.